**Token cost of a Claude Security codebase scan**

A codebase scan by the Claude Security plugin for Claude Code can consume a lot of tokens. Three things make the cost grow: the size of the repository, the scan effort (the setting for how deep the scan goes), and the model. Each has a matching way to spend less. You can scan a smaller area, choose `low` scan effort, or change the model. Change the model before starting the scan, by running `/model` in your session.